**Enterprise Frontier Safeguards: values the customer supplies before registration**

Enterprise Frontier Safeguards (EFS) needs several values from your customer before you can register a bucket that they hold on Claude Platform. Two are the same on either cloud: a new bucket name, and the region for that bucket. The rest identify the customer's cloud account or project:

- **Amazon S3:** the customer's AWS account ID.
- **Google Cloud Storage:** the customer's Google Cloud project number and their project ID.